A repeated raise on the same group's spend cap in Claude Enterprise has two possible meanings. Usage may be growing, or the cap may have been set below what members actually need. A cap that is too low blocks real work and does not reduce the underlying spend. The review should ask which case applies, then adjust the settings when usage is the symptom and re-base the cap when the cap is the problem.